If the second of four calls fails, the third and fourth must not run, and each of them is answered with exact text that the tool defines. Concurrency is also ruled out, because the calls have to execute in their order of appearance. These stricter requirements in the Claude API apply when one turn contains several member tool calls of the browser use tool or the computer use tool, an arrangement called a batch action.